**Beginner chapters of Anthropic's prompting tutorial: what do they cover?**

Three chapters make up the Beginner level of Anthropic's Prompt Engineering Interactive Tutorial, found in the anthropics/courses GitHub repository. Chapter 1 is Basic Prompt Structure, which learners open as `01_Basic Prompt Structure` to start the course. Chapter 2 is Being Clear and Direct, and Chapter 3 is Assigning Roles. Each one consists of a lesson and a set of exercises. After these three, the course moves on to the Intermediate level, which begins with Chapter 4, Separating Data from Instructions.